Suppose a deployment script for a Claude Enterprise MCP tunnel reads the verified chart digest from a variable, and the variable turns out blank. Helm would then accept whatever chart the registry serves, so the script must halt instead of continuing. With a real digest in hand, the step is `helm install`, chained to a rollout check, under a release name that includes `mcp-tunnel`:

```bash
helm install mcp-tunnel \
  oci://us-docker.pkg.dev/anthropic-public-registry/charts/tunnel:<chart-version>@<chart-digest> \
  -n mcp-tunnel \
  -f values.yaml &&
  kubectl -n mcp-tunnel rollout status deployment/mcp-tunnel
```